Someone setting up a new server needs a real secret to put in `ANTHROPIC_API_KEY` before calling the Claude API. Asking an organization admin to pull an existing key's value through the Admin API will not work, since Retrieve API Key and List API Keys give back just a partly hidden hint. The way to obtain the secret is to create a Developer API key, which is done on the API keys page of the Claude Console (`platform.claude.com/keys/api-keys`).